**Redacted thinking: the second thinking block type**

Redacted thinking is a block type that can appear in a Claude API response when thinking, the feature that lets Claude reason through a problem before it answers, is in use. It exists alongside the ordinary thinking block, so the response format has two block types for thinking. Visibility has no effect on cost: the tokens that Claude uses to think are billed as output tokens whether or not the response shows them, and `usage.output_tokens` includes the full thinking.